Priya maintains a web app and wants a warning whenever a debug call lands in her code. She typed the call straight into a rule's pattern, dot and opening parenthesis included, and wonders whether those characters mean what she intends.

The writing-hookify-rules skill of the hookify plugin, in anthropics/claude-plugins-official, answers this. A hookify rule is a markdown file whose regex pattern triggers a message. Most characters match themselves, so `rm` matches "rm". Special characters need a backslash to match literally. A bare `.` means any character, so a literal dot is `\.`. Parentheses become `\(` and `\)`, and brackets become `\[` and `\]`.

Priya's frontmatter therefore contains:

```yaml
event: file
pattern: console\.log\(
```

Both the dot and the parenthesis are escaped, and the pattern matches "console.log(".